A backend developer is giving each sandboxed job its own extra set of reachable hosts, and she needs a label for each job. Numbering them 1, 2, 3 or hashing the command text looks convenient.

Anthropic Sandbox Runtime (srt) rules those choices out for per-command network allow lists. Its proxy learns which invocation a connection belongs to from the proxy username, and the client inside the sandbox presents that username. The `commandId` is therefore the only thing binding a connection to an allow list. It must be unguessable, with at least 128 bits of randomness, and never a counter, a timestamp or anything derived from the command.

```typescript
import { randomBytes } from 'node:crypto'

const commandId = randomBytes(16).toString('base64url')
```

This yields 128 bits of randomness in 22 characters. She passes the id to `wrapWithSandbox` as `{ commandId }` and uses the same id with `registerCommandNetworkLists`.